A platform engineer is asked to run the legal team's renewal checks as a hosted agent. The lawyers already use a similar tool in Claude Code, and the company's contracts sit in Agiloft. He wonders whether he must rebuild the logic and whether it will work as shipped.

No rebuild is needed. The Renewal Watcher template in anthropics/claude-for-legal is the Managed Agent cookbook for `POST /v1/agents`, paired with the commercial-legal plugin, and it shares its source with the `renewal-watcher` Claude Code agent and the `renewal-tracker` skill. It does need adapting, though: the README calls it a "cookbook, not a product." It assumes Ironclad as the CLM (contract management system) of record because the paired plugin assumes that. Teams on Agiloft, Ironclad alternatives, iManage or a Google Drive of signed PDFs should swap the MCP endpoint, the address through which the agent reaches the contracts.